# Worked example: showing a recipe as Claude writes it, then reporting its token count

A small kitchen helper written in Rust asks Claude for a recipe through the Claude API Rust SDK. The cook should see the words appear as they are generated, and the developer wants the number of output tokens at the end. Assume that `client` is the SDK client and `params` holds the request.

```rust
use std::io::Write;

let mut stream = client.messages().create_stream(params).accumulate().await?;
while let Some(event) = stream.try_next().await? {
    if let Some(text) = event.text_delta() {
        print!("{text}");
        std::io::stdout().flush()?;
    }
}
let message = stream.final_message().await?;
println!("\n{} output tokens", message.usage.output_tokens);
```

Follow three moments in a run.

**An event without text arrives.** The call `stream.try_next().await?` yields it, and the loop body runs once for it. Because `event.text_delta()` has nothing to return, the `if let Some(text)` block is skipped and the screen stays as it was.

**An event with a text delta arrives.** A text delta is a fragment of the reply, for instance "Dice two onions". This time the `if let` matches. `print!("{text}")` writes the fragment without adding a line break, and `std::io::stdout().flush()?` pushes it to the terminal at once. The import `use std::io::Write;` at the top of the file brings `flush()` into scope.

**The events run out.** The `while let Some(event)` pattern stops matching and the loop exits. Throughout the loop the stream was bound with `let mut stream`.

The token count comes from the accumulated message, not from the printed fragments. Awaiting `stream.final_message()` produces that message, and `message.usage.output_tokens` holds the figure. The `\n` that opens the format string moves the report below the last line of the recipe.